A tool call from Claude that is labeled `get_weather` corresponds to a Java class called `GetWeather`. The Anthropic Java SDK produces the label itself when a class is registered through the beta `addTool(Class<T>)` method: it takes the simple class name and rewrites the camel case as all-lowercase snake case. Code that routes tool calls compares against this converted form, which it reads from a `BetaToolUseBlock` with `name()`.

```java
System.out.println(toolUseBlock.name()); // get_weather, for a call to the GetWeather tool
```